**An instruction file saved mid-session**

A developer edits a project's instruction file while an agent running on Claude Opus 5.5 is working. The harness re-reads that file from disk for every request and places it in `system`, so the prompt now differs from the one that produced the earlier reasoning, and preserved thinking on the Claude API requires a match. Git status, the working directory, the time, a user line, feature flags, version strings and token or turn counters behave alike, in `system` or the first user message. The code to read is prompt assembly.